**New to this. People keep mentioning "skills" in Claude. What is one, and is it running all the time?**

A skill is a set of standing instructions written for one kind of job. Standing instructions are directions Claude can follow without your retyping them, and a skill packages them so you can trigger them when they would help.

It is not always active. Claude loads a skill's instructions when the skill is triggered, and until then the skill occupies little room in Claude's context window. Compare that with global instructions, which you also write but which sit in every chat regardless of topic. If your directions apply to a single type of task, a skill is the more flexible way to give them to Claude.